**Q: Is the Commercial Legal plugin for Claude just a redlining tool?**

It covers more than that. Commercial Legal is one of twelve practice-area plugins for legal teams, and it does four kinds of work. It reviews vendor agreements, NDAs and SaaS subscriptions against your playbook, whether that playbook is sales-side or purchasing-side. It tracks renewals and cancel-by deadlines before they're missed. When an issue needs sign-off, it routes the escalation to the right approver. It also translates reviews into summaries written for business stakeholders. For contract redlining in Claude Cowork, the plugin's `/review` skill is the starting point.